**Client-side compaction under preserved thinking**

On Claude models with preserved thinking, such as Claude Fable 5.1 and Claude Haiku 5.5, the `signature` on each `thinking` block records the conversation that produced it: the system prompt, the tools and every earlier message. When a transcript is replayed, the Claude API recomputes that record and requires a match. This prefix check has direct consequences for two popular ways of shortening a conversation in application code.

The first is keep-tail compaction, in which older turns are replaced by a summary and the newest turns are kept word for word. The kept turns look untouched, but their thinking was generated while the complete history stood in front of them. After the summary takes that history's place, the check fails on exactly those turns.

The second is background compaction, in which the summary is built off the critical path and swapped into the transcript later. It fails in the same manner, for each turn that was produced above the swap point.

Neither scheme has an append-only client-side form, meaning one that leaves everything already sent unchanged, unless the `compact-2026-09-04` beta is used. Without that beta, an application has four choices:

1. Move to server-side compaction or context editing, where the product can use them.
2. Adopt simple compaction, which sends the summary and the new turn and replays nothing older.
3. Keep the scheme and strip thinking from the retained turns, deterministically and with a record of the strip.
4. Keep the scheme and send `drop_block`, the setting under which the API drops the failing thinking blocks.

With the beta, which provides on-demand compaction, an append-only form exists. It is treated as one more candidate to measure, and the existing scheme's result under `drop_block` supplies the before number.